**`ALLOW_ENVIRONMENT_KEY_IN_SANDBOX`**

`ALLOW_ENVIRONMENT_KEY_IN_SANDBOX` is a setting of the Vercel self-hosted sandbox demo in Anthropic's claude-quickstarts repository. Some environments do not issue per-session secrets, and by default the demo's Vercel Function refuses a work item that has no secret: it force-stops the item and logs `REFUSED`. Setting the variable to `true` with `vercel env add` runs such an item anyway, with the environment key inside the Sandbox. Do that only when every session in the environment trusts every other.

```sh
vercel env add ALLOW_ENVIRONMENT_KEY_IN_SANDBOX
```